# Agent loops in Python: which tool calls get a result after a handover?

An agent streams `claude-fable-5` on the Claude API with server-side fallback (beta `server-side-fallback-2026-07-01`). The model finishes a client tool call, starts some text and then refuses, and `claude-opus-4-8` continues on the same stream. The assembled `content` can now hold `tool_use` blocks on both sides of the `fallback` block that marks the handover.

Only calls after the last marker belong in the next turn. With `content` as a list of dictionaries:

```python
cut = max(
    (i for i, b in enumerate(content) if b["type"] == "fallback"),
    default=-1,
)
live_calls = [b for b in content[cut + 1:] if b["type"] == "tool_use"]
```

A `tool_use` block ahead of the marker is removed from the history, and the agent sends no `tool_result` for it.

Server tools follow another rule. A `server_tool_use` block ahead of the marker stays, along with its result. It's dropped only if no result exists.

The prose near tool calls needs care, because two block types hold it. `text` survives on either side. `connector_text`, which some responses use for text between tool calls, is dropped ahead of the marker, as are `thinking` and `redacted_thinking`.

Finally, the request that delivers the tool results includes the `fallback` block in its history. It must use a `server-side-fallback` beta for that block to be accepted, even when this step of the loop leaves `fallbacks` unset.

A request that enables Resumable Messages has different rules for which blocks remain in `content`.